**After I mark a call as running, does Anthropic hold the connection and watch the job for me?**
*I was planning to keep my side thin and let the API tell me when something has gone on too long.*

That plan won't work with async tools on the Claude Messages API. During a wait, the API keeps no connection open and measures no timeout. It also doesn't report which calls are running. All it knows about a call's state comes from reading the conversation.

Four jobs belong to your application: running the work, keeping track of the running calls, doing the waiting, and sending each result when it's ready. If you want to know that a job has taken too long, your own code has to notice.